A game studio's lone DevOps engineer, Mateo, already has a Claude workspace on Google Cloud and wonders which settings he must fill in before Terraform can manage it.

In the Anthropic Terraform provider, both `platform = "google_cloud"` (Claude Models on Google Cloud, Anthropic managed) and `platform = "aws"` (Claude Platform on AWS) use your cloud credentials and require `workspace_id`, the `wrkspc_...` ID of a workspace that already exists. Beyond that, the requirements differ. Google Cloud requires `google_cloud_project`, the project ID, and accepts an optional `google_cloud_location` that defaults to `global`. AWS requires `aws_region` and `aws_account_id`. Mateo's block is short because he keeps the default location:

```terraform
provider "anthropic" {
  platform             = "google_cloud"
  google_cloud_project = "my-project"
  workspace_id         = "wrkspc_01..."
}
```

Had the studio been on AWS, he would have set the region and account ID in place of the project.